The `/draft-response` skill belongs to the customer-support plugin in Anthropic's knowledge-work-plugins GitHub repository, and it drafts customer-facing replies. Among its response templates are ones for acknowledging a billing or account issue, responding to a feature request that won't be built, communicating an outage or incident, and following up after a customer has gone silent. Each template is a message with bracketed placeholders, such as `[Name]` and `[Your name]`, that are filled in for the specific case.